An operations analyst named Wen reviews her agent's replies and finds long chains of addition written out in the text, one figure after another, copied from bulky tool results. She would prefer that code did the sorting and summing.

Regular tool calling produced this pattern in the Claude Cookbook expense example of November 24, 2025. There, `claude-sonnet-4-6` picked out each engineer's approved travel expenses, added them line by line in its text reply (for Bob Martinez, $180.16 + $10.07 + $20.76 = $210.99) and compared each total with the budget.

Programmatic Tool Calling (PTC) on the Claude API is designed to move such processing elsewhere. Claude writes code that calls the tools and works through their large results in the Code Execution environment, without a round trip through the model for every call. To enable it, Wen's tool definitions need the `allowed_callers` field; without it, a tool defaults to model-only invocation.